A user who picks only M&A when setting up Anthropic's Corporate Counsel Plugin skips the board, public company and entity management interviews altogether, because the chosen modules decide both the practice profile's sections and the active skills. The choice isn't final, since `/corporate-legal:cold-start-interview --module [name]` adds a module later. Multiple selections are described as common, with all four not unusual for a general counsel. This step is module selection in the corporate-legal cold-start interview skill, in the anthropics/claude-for-legal repository.